**Getting an uploaded file into Claude's code execution tool**

When a file uploaded to the Claude Files API should serve as input to the code execution tool, the Messages API request needs a block built differently from the ones for documents and images. A `document` or `image` block wraps the file's ID in `source`:

```json
{"type": "document", "source": {"type": "file", "file_id": "file_011CNha8iCJcU1wXNR6q4V8w"}}
```

For code execution, drop the `source` wrapper and put `file_id` directly beside `type`. The resulting block is called `container_upload`:

```json
{"type": "container_upload", "file_id": "file_011CNha8iCJcU1wXNR6q4V8w"}
```